Three things feed the `anthropic-beta` header when the Anthropic Terraform provider reads a Claude Tag Slack workspace. One is fixed: `experimental-claude-tag-2026-10-21` goes out every time, with no configuration needed. Another is whatever the provider's own `betas` contain. The last is optional and set per block, through the `betas` list of strings on `anthropic_beta_claude_tag_slack_workspace`. The block below omits that list and still sends the fixed value.

```hcl
data "anthropic_beta_claude_tag_slack_workspace" "plain" {
  id = var.workspace_id
}
```